**Q: I'm nervous about pointing an AI at untrusted plugins inside our CI. My understanding is that the scan-plugins reviewer gets no tools and can't touch the runner. True?**

True. The scan-plugins action in anthropics/claude-plugins-community uses `scripts/review.py` to send the policy prompt and all of the plugin's files to Claude with no tools. The model sees only the request, so it can't read the runner, run anything or use the network. When the plugin has at most 1.5 MB of text, everything goes in one request. Some non-text files get special handling: zip archives of at most 4 KB are shown as hex, while images, fonts and documents are listed without their content.